**The `ANTHROPIC_API_KEY` environment variable**

`ANTHROPIC_API_KEY` is the environment variable that holds your key when you authenticate to the Claude API with an API key. The Anthropic SDK and `ant`, Anthropic's CLI, both read it automatically. Set it like this, substituting your own key:

```bash
export ANTHROPIC_API_KEY="sk-ant-..."
```

This command sets the key for the current shell session only. Setting it for every new shell, or on Windows, is a separate procedure.